The Zoom plugin is a partner-built Claude plugin in the GitHub repository anthropics/knowledge-work-plugins, made for planning, building and debugging Zoom integrations. Its OAuth flows guide states that Zoom supports four OAuth 2.0 flows: Server-to-Server (S2S) OAuth, User OAuth, Device Flow and Chatbot. The guide is meant to help a developer choose the right one of the four and understand how each works.